The Claude for Manufacturing plugin's `shared/replies.md` tells a skill how to talk about a system that the plant profile's `### Systems` section lists as `file`. When working from that system's exports, the skill says so, as in the example "NetSuite: from the export, per your profile". It does not tell the person the system "needs authorising", and it does not give connector setup steps. The exception is when the person asks how to connect the system.